The operations director of a marketing agency wants to know how staff use of Claude divides among the brands that the agency serves. A single total for the whole company doesn't answer that. The agency runs Claude Desktop on a third-party cloud, and its teams organize their work in Cowork projects.

Cowork usage tags address this question. A usage tag is a label, such as client, that people fill in on their Cowork projects. Admins of organizations running Claude Desktop on a third-party cloud can break down usage by those tags. If each account team fills in the client tag on its projects, the agency's admin can see usage by client.

Usage tags are in beta, as Anthropic announced on December 8, 2026. The breakdown is based on the values that people enter on their projects.